**Comparing the two groups of services behind SEO by Markifact**

The Claude marketplace listing for the SEO by Markifact plugin names five outside services. It attaches them to two different jobs that Markifact's SEO MCP performs. SEO means search engine optimization, and an MCP (Model Context Protocol) connection gives Claude access to external tools and data.

| Job, as Markifact's listing describes it | Services named |
|---|---|
| Pulling reports | Google Search Console and Bing Webmaster |
| Researching keywords, backlinks and competitors | Semrush, Ahrefs or DataForSEO |

The first group consists of the search engines' own tools for site owners. Markifact says its SEO MCP pulls reports from Google Search Console and from Bing Webmaster, and the listing joins those two names with "and."

The second group is tied to research on three topics. Keywords are the terms people type into a search engine, backlinks are links that point to a site from other sites, and competitors are the other sites seeking the same searchers. For this work the listing names Semrush, Ahrefs or DataForSEO, joined with "or," so the three are presented as alternatives.

Both jobs sit inside a plugin whose listing opens with a single aim, which is tracking rankings, traffic and indexing from within Claude.